**The first conversation on a new version**

Dmitri, a backend developer, launches Claude Code on Monday, sees that the version number went up, and starts a fresh conversation. The first reply is slower than he expects, and he wonders whether the new release is broken.

The delay is the prompt cache being built. The API caches by matching the start of each request, the prefix, exactly against content it recently processed, and Claude Code places the system prompt and tool definitions at the very front. A new Claude Code version typically updates the system prompt or the tool definitions. Everything later then sits behind a different prefix, so the first conversation started after an upgrade builds its cache from the top. Dmitri needs to do nothing, because the following turns read the new cache. Setting `DISABLE_AUTOUPDATER=1` lets him control when upgrades apply.